At an electronics retailer, Lena maintains a classifier that sends each shopper to one of four specialist bots. Her system prompt has also filled up with instructions that concern a single tool. She asks what a cleaner structure looks like.

The `anthropics/commerce-agents` reference, used by the commerce-builder plugin's `/review-commerce-agent` command, replaces a router or one agent per domain with one model per conversation, with procedures written as skills. The modules are `stream_turn` in the role's `orchestrator.py` (the role being shopping or merchant), `SkillRegistry` in `commerce_common/skills.py`, and the role's `skills/` folder.

For rules, the reference places each at the layer matching how often it applies. A most-turns rule in a skill and one tool's rule in the prompt both count as findings to convert. The relevant code is `build_static_system` in the role's `prompt.py` and `build_tools` in `tools/registry.py`. The commerce-architecture skill covers both patterns.